**Q: I was browsing plugins in the Claude marketplace and saw one called Cortellis. Is that something for pharma regulatory work, and who actually makes it?**

Yes, it is aimed at drug regulation. Cortellis is a plugin in the Claude marketplace, and its listing describes it as the Cortellis Regulatory Intelligence MCP server by Clarivate. MCP stands for Model Context Protocol. Clarivate is the company behind the server, and according to the listing its purpose is global drug regulatory data and intelligence. The Cortellis listing also carries the "Anthropic verified" label, so while Clarivate is the maker of the Cortellis Regulatory Intelligence server, the plugin appears in the marketplace as one that Anthropic has verified.